Participants who withdraw, are lost to follow-up or leave missing data have to be allowed for in a trial's enrollment target. Dividing each arm's calculated size by one minus the expected dropout rate does this, with the rate typically set at 15% and backed by similar trials:

```
Adjusted N = N / (1 - dropout rate)
```

Anthropic's clinical-trial-protocol skill, part of the anthropics/healthcare GitHub repository, shows this formula in the dropout paragraph of Section 9.2, Sample Size Determination.